Does the task live on a desktop or on the web? If Claude has to take screenshots of a desktop environment and control its mouse and keyboard, the Claude Platform feature to use is the computer use tool. If Claude instead has to navigate, read and interact with webpages inside a browser environment that is your own, the feature is the browser use tool.